Yuki isn't an Owner, but she administers Claude in Slack for her company. She hands a channel's setup to an analyst on the User level, expecting him to start at once, and he is listed as **Not in effect**.

Yuki is a Claude Tag admin on the Enterprise plan: her custom role has the **Claude Tag Admin** permission plus **Identity & Access** set to **Can manage**, which lets her add channel managers. The channel manager role only works on the **Custom roles** access level. For a Claude Tag admin, moving the member to that level also needs **User Management** set to **Can manage** on her role.

Her role lacks it, so the analyst was added without the move. He shows **Not in effect** until his access level is changed on the Members page.